Approving a single calendar edit doesn't have to give Claude ongoing permission. Suppose Claude asks to add a 30-minute budget review to your Google Calendar: after reading the request, you can accept just that change, and Claude will come back with a new request the next time. The option that does this for the Google Calendar connector is **Allow once**.